`client.beta.sessions.events.stream` in the Python SDK opens the event stream of a Claude Managed Agents session. It delivers only events that come after it opens, so the message is sent from inside the `with` block:

```python
import os

from anthropic import Anthropic

client = Anthropic()
session_id = os.environ["SESSION_ID"]

with client.beta.sessions.events.stream(session_id) as stream:
    client.beta.sessions.events.send(
        session_id,
        events=[{"type": "user.message", "content": [{"type": "text", "text": "Summarize what you did."}]}],
    )
    for event in stream:
        match event.type:
            case "agent.message":
                for block in event.content:
                    if block.type == "text":
                        print(block.text, end="")
            case "session.status_idle":
                if event.stop_reason.type != "requires_action":
                    break
            case "session.status_terminated":
                break
```

The reply is in the text blocks of `agent.message` events.